**Controller getters on `IMeetingService`**

`IMeetingService` in the Zoom Meeting SDK for Windows hands out feature controllers through five getter methods, each returning a pointer to the matching interface. The partner-built Zoom plugin in Anthropic's knowledge-work-plugins repository lists `GetMeetingVideoController()` (`IMeetingVideoController*`), `GetMeetingAudioController()` (`IMeetingAudioController*`), `GetMeetingRecordingController()` (`IMeetingRecordingController*`), `GetMeetingParticipantsController()` (`IMeetingParticipantsController*`) and `GetMeetingChatController()` (`IMeetingChatController*`). Its raw recording example obtains the recording controller this way:

```cpp
IMeetingRecordingController* recordCtrl =
    meetingService->GetMeetingRecordingController();
```